**I assume the Airwallex plugin for Claude can only list beneficiaries and has no tool for adding one. True?**

No. The Airwallex plugin's listing in the Claude marketplace includes a tool for adding one, named `create_beneficiary`. It is one of three beneficiary tools on the page:

```
create_beneficiary
get_beneficiary_schema
list_beneficiaries
```

By their names, the first creates a beneficiary, the second retrieves the beneficiary schema, and the third lists beneficiaries. The Airwallex listing shows the names of these tools without their parameters.